**What an MCP tool result looks like at runtime in the TypeScript Agent SDK**

When a tool named `mcp__<server>__<tool>` returns, the server determines whether you get plain text or a list of content blocks, each with a `type` field. You can also receive `undefined`, which the exported type doesn't model, so check for it yourself:

```typescript
if (typeof result === "string") {
  // text result
} else if (Array.isArray(result)) {
  // content blocks
} else if (result === undefined) {
  // possible, though not in the type
}
```

The TypeScript Agent SDK exports this type as `McpOutput`. Its last branch, a plain object, was left by schema generation.